To run a structured operational review from Claude, look through an incident.io catalog, or query telemetry from observability tools that are connected, a user can add the incident.io connector. The Claude marketplace page for it on claude.com states these abilities as "Browse your catalog, query telemetry from connected observability tools, and run structured operational reviews."